**After repeated crashes or failed starts in Claude Desktop**

When Claude Desktop crashed again and again or failed to start, versions before v2.110.0 retried straight away. The release of 2026-09-15 replaced immediate retries with waits that grow longer from one attempt to the next. It also revised the error screen for this situation, which began describing what had happened and offering a button labeled Restart Claude.